# Test Plan: An In-House Wrapper Around Claude API Server Tools

**Scope.** The wrapper sends Claude API requests that use server tools, which Anthropic executes, in both streamed and batch form. Each case states the platform behavior and the assertion.

**Case 1: call input builds up gradually.** Server-tool events travel in the normal server-sent events (SSE) flow. A `server_tool_use` block that Claude calls directly starts with a `content_block_start` event, and `input_json_delta` events follow, just as for a client `tool_use` block. Assert that the accumulator used for client calls also assembles this input.

**Case 2: the result comes whole.** A result block such as `web_search_tool_result` is delivered in a single `content_block_start` event, and no deltas follow. Assert that the wrapper stores the result from that event and does not wait for fragments. Before adding fixtures for another tool, check that tool's own page, which documents any event names that differ.

**Case 3: an organization conflict is surfaced.** Request-level domain restrictions work alongside those configured in the Claude Console. Send `allowed_domains` containing a domain that the organization blocks. Assert that the `400` error reaches the caller intact, since it names the conflicting entries.

**Case 4: no server tool is barred from batches.** All server tools support batch processing. The agentic loop behaves as it does synchronously, with a higher per-turn iteration limit. Fixtures should mirror common workloads: enriching a dataset from the web, checking many documents against current sources, and running analysis code over many files.

**Case 5: paused results continue.** A batch loop that reaches the iteration limit ends with `stop_reason: "pause_turn"`. Assert that the wrapper submits a follow-up request holding the returned content.

**Case 6: Resumable Messages (beta).** When a request enables this feature, assert that the continuation goes into a later batch and sends the resumption token with the paused content.